A developer has just cloned a repository and is about to launch its download script from inside the clone. She pauses: which servers will it contact, and where will the files land?

The script is `fetch-sample.sh` from the Binder Gauntlet sample in Anthropic's life-sciences repository. It downloads only from `files.rcsb.org` and `rest.uniprot.org`, and it creates `target/` and `controls/` in the directory it is run from, with everything except the multiple-sequence alignment, which the user builds. The README says to read it before running it; it is about forty lines. It also says to run it from an empty working folder outside the repository, so that fetched files never end up in a commit:

```bash
mkdir ~/binder-run && cd ~/binder-run
sh <path-to-this-repository>/binder-gauntlet/sample/fetch-sample.sh
```